Lars is wiring project activity into his consultancy's Claude adoption dashboard, and his type checker complains that the items coming back aren't the type he annotated. He had assumed there was a single call for project figures.

The Anthropic Python SDK has two separate project analytics methods in its beta namespace:

```python
chat = client.beta.organization.analytics.apps.chat.projects.list(**params)
sessions = client.beta.organization.analytics.projects.list(**params)
```

`client` is the SDK client and `params` holds the request parameters. The call nested under `apps.chat` requests GET /v1/organizations/analytics/apps/chat/projects and returns `SyncPageCursor[BetaAnalyticsProjectActivity]`. The shorter call requests GET /v1/organizations/analytics/projects and returns `SyncPageCursor[BetaAnalyticsSessionProjectActivity]`.

Lars had annotated `BetaAnalyticsProjectActivity` while calling the shorter path. To receive that type he needs `analytics.apps.chat.projects.list`; if he keeps `analytics.projects.list`, the annotation becomes `BetaAnalyticsSessionProjectActivity`.